**Accruing for goods received but not yet invoiced**

When goods or services have arrived by the end of a period but no invoice has, Anthropic's finance plugin records the cost as an accrual. Accrued liabilities are credited, and expense accounts are debited unless the item is capitalizable, in which case asset accounts take the debit. Purchase order receipts, contracts or estimates supply the amount. The plugin's `journal-entry` skill calls this entry type `ap-accrual`, for accounts payable accrual.